A payments startup has an incident channel in Slack that sits silent for days and then floods. Claude sometimes stops following it, and engineers have taken to posting filler messages in the hope of keeping it around.

The Claude Tag API, in beta for Claude Enterprise organizations only, handles this with `reply_mode`, an object such as `{"type": "mention_only"}` that sets how Claude takes part in a channel.

Under `automatic` (**Respond automatically** in claude.ai), Claude reads along and replies where it can help, yet it may stop reading a quiet or busy channel by itself. `always_awake` (**Always awake**) behaves the same, minus that self-initiated stop.

The startup sends `{"type": "always_awake"}` as `reply_mode` in the `settings` object of Update Slack Channel. The mode is stored only on channels, and `always_awake` might not be available in a given one.